**Two gestures that a remote library catalogue never supports**

The remote session that a public library uses for its cataloguing software has no middle mouse button and can't keep a key pressed. Its developer has been telling Claude Opus 5.5 in the prompt to avoid both. The computer use toolset on the Claude API has a direct setting: `configs`, an object keyed by the name of each member tool (one action, such as `scroll`).

```json
{
  "type": "computer_toolset_20260801",
  "configs": {
    "middle_click": { "enabled": false },
    "hold_key": { "enabled": false }
  }
}
```

Each member takes two settings. `enabled` is `true` by default for all 17 members, `zoom` among them. `defer_loading`, which serves tool search, is `false` by default. The 15 members left out here keep those defaults. Should Claude still call a withheld member, the application answers that block with a `tool_result` that has `is_error: true`.